**Q: Do MCP process changes and extensions have to wait for a March or September spec release to go live?**

They aren't tied to the specification release date. Under SEP-3398, the Model Context Protocol (MCP) release cycle proposal accepted on 2026-10-14, Process and Informational SEPs can take effect once they are accepted and their implementation requirements are complete. Extensions keep a publication lifecycle of their own.

One part of the calendar still binds them: Core Maintainer review follows the scheduled window, which opens 6 months before a release and closes at soft freeze, 2.5 months before it. The specification freezes themselves apply to the scope of the specification release that is being prepared.